**Q: There are too many knobs. Model, effort, caching, output shape... when does testing Claude API latency changes one at a time stop making sense?**

Consider a search over configurations in two situations: when many levers compete, or when model and effort are in play. A lever is any change that could shorten the wait, and your list meets both conditions. A search compares whole configurations, which matters because latency effects don't simply add.

Attribution works differently afterwards. For each change kept in the final configuration, its contribution is how the result moves when that one change alone is removed. If the winner includes lower effort, report what happens to the result with effort restored and everything else left in place. Don't make extra billed runs only to fill in that part of the report.